**If I pass `event_deltas[]=agent.thinking` to the Managed Agents event stream, I get the agent's reasoning streamed in fragments, right?**

No. On the beta Stream Events endpoint for Claude Managed Agents, the `agent.thinking` preview is start-only. It signals that the agent has begun extended thinking, and the `agent.thinking` event itself concludes it. The type that streams `content_delta` fragments is `agent.message`.

The `event_deltas[]` query parameter, which turns on previews of events still being produced, accepts one or more event types and may be repeated:

```http
GET /v1/sessions/{session_id}/events/stream?event_deltas[]=agent.message&event_deltas[]=agent.thinking
```

Previews are sent only for the types you request. A connection that asks for `agent.message` alone gets no thinking-start signal, and one that asks for `agent.thinking` alone gets no message fragments.